Each new film at a post-production studio gets a Slack channel, and a script adds Claude to it. The script's author treats any error as proof that the channel was left untouched. With the Claude Tag API, in beta for Claude Enterprise organizations, that assumption is unsafe, because a failed Set Up Slack Channel request may still have set the channel up.

The two relevant statuses differ in what they reveal. On a `409`, the API signals the situation with an error code in `error.details.error_code`:

```text
slack_channel_set_up_settings_conflict
```

On a `503`, a setup request carries no error code at all, and the response doesn't say whether the setup was stored. The channel might already be set up. The script should record the outcome as unknown and resend the unchanged request with exponential backoff, limiting the number of retries.